Skill discovery from `.claude/skills` is a side effect of mounting a GitHub repository in Claude Managed Agents (beta). The directory must be at the repository's root, and the feature works in cloud sandboxes only. Discovery runs a single time per session and looks at the repository state checked out at session start, so the branch or commit cloned at that moment determines which skills load.